**The lifecycle of a Claude Code plugin component**

Anthropic's claude-plugins-official GitHub repository contains a plugin called plugin-dev, and its plugin-structure skill includes a reference file named component-patterns.md. That file describes advanced patterns for organizing the components of a Claude Code plugin, such as commands, agents, skills and hooks. It begins by dividing a component's life into two phases: discovery and activation.

*Discovery* takes place when Claude Code starts, and it has five steps:

1. Claude Code scans the enabled plugins, reading `.claude-plugin/plugin.json` (the plugin manifest) for each one.
2. It discovers components by looking in default paths and in custom paths.
3. It parses definitions, reading YAML frontmatter and configurations.
4. It registers the components, which makes them available to Claude Code.
5. It initializes, starting MCP servers and registering hooks.

The reference adds a note on timing: "Component registration happens during Claude Code initialization, not continuously."

*Activation* is the phase in which components are used, and each type has its own trigger. A command runs when the user types a slash command, which Claude Code looks up and executes. An agent is chosen when a task arrives: Claude Code evaluates capabilities and selects one. A skill is loaded when the task context matches the skill's description. Hooks respond to events, so when an event occurs Claude Code calls the hooks that match it. An MCP server becomes involved when a tool call matches that server's capability, and Claude Code then forwards the call to the server.